**Silencing permission pushes whenever you're at the computer**

Claude Code already holds back Remote Control phone notifications while you're typing in the connected terminal, but you may also want no pushes for permission prompts and questions whenever you're at the machine. A marker file can signal your presence. Have a screen-lock listener or a comparable tool write the file on unlock and remove it on lock. This works only outside Remote Control's server mode. To tell Claude Code where the marker file lives, put its path in the `CLAUDE_CLIENT_PRESENCE_FILE` variable.